**Tool search and MCP servers in Claude Code**

Tool search defers a session's MCP tools in Claude Code, and this is the default on supported models. With tools deferred, Claude Code holds the tool list from the conversation's first request fixed for the entire conversation. An MCP server that connects or disconnects mid-session therefore disturbs nothing already in the prompt cache. If a server finishes connecting after the first request, its tools arrive as deferred definitions, which Claude loads on demand.